**Where else `bootstrapHeaders` and `bootstrapHeadersHelper` headers are sent**

`bootstrapHeaders` (static HTTP headers) and `bootstrapHeadersHelper` (an executable that prints a JSON object of headers) supply request headers for Claude Desktop's fetch from a bootstrap server, both since version 1.32885.1. The same headers also go to a plugin marketplace under two conditions. The marketplace must be on the bootstrap server's own origin, and its entry in `allowedPluginMarketplaces` must set this:

```json
"credentialKind": "inferenceCredential"
```